The beta header `thinking-binding-controls-2026-08-01` serves two separate goals on the Claude Messages API. Both relate to preserved thinking, the check that replayed `thinking` blocks match the history that produced them. Sent alone, it finds history edits in production traffic at zero risk: enforcement is not turned on, and on requests that get no error the failing blocks are listed as `thinking_mismatch_allowed`. Combined with `prefix_mismatch_behavior: "drop_block"` under `thinking.block_binding`, and applied to a test slice of traffic, it measures what enforcement costs.